An HR policy owner has been assigned three gaps and wants to estimate the effort: is each one a small edit, a rewrite, or a document written from nothing?

The `gap_type` field in the tracker of the gap-surfacer skill, part of the regulatory-legal plugin in Anthropic's claude-for-legal repository, answers that. A `partial` gap means her policy addresses the topic but does not fully cover the new requirement, so it needs an amendment. A `full` gap means the policy contradicts the requirement or silently omits it, so it needs a rewrite or a new section. A `new-policy` gap means no existing policy covers the requirement and one has to be drafted. For all three types, the typical reminder comes 30 days before the `due` date.